Updating Claude Desktop, allowing network access, and asking members to back up local work are among the tasks that get macOS and Windows computers ready to run Cowork in Claude Desktop under HIPAA. This preparation falls to the IT or security administrator, and Anthropic recommends starting with it and completing it before the setting is turned on. Applying the HIPAA configuration itself, a Claude Enterprise organization setting, is the job of the Primary Owner.